**I've heard that the Claude Code cost webinar for Google Cloud also deals with how widely people use the tool, right down to plugins. Is that correct?**

That is correct. Measuring AI adoption across an organization is one of the topics of the webinar "How to control costs and show ROI for Claude Code on Google Cloud". The measures it covers include active developers and session counts, along with how teams are using skills and plugins. Adoption is listed as a topic of its own, next to showing the return on the investment, controlling AI costs, and keeping cost and access data accurate.